**A reviewer approved a workflow thread's tool call late and the API returned 200. So the tool ran?**

Not necessarily. In Claude Managed Agents (beta), a tool confirmation that comes too late still returns 200, and that status doesn't mean the tool ran.

A call can expire because it belongs to a thread of a dynamic workflow run. When the run finishes with that thread, or the run itself ends, any call from the thread that still waits on your client is void. The server writes no result for it, and it can refuse a tool result you send later with a 400. Handle that 400 as a possible outcome of a slow answer. An interrupt is a separate case: it ends no run, and after one the call might still wait on you.